A graduate student named Tomasz is about to spend a month on a thesis chapter with Claude's help. He has twelve reference papers and an outline, and his plan was to paste in whichever one seemed relevant on a given day.

A better first step is to start a project in the Claude apps and upload those core working documents to its project knowledge section right at the start. Documents added to a project are cached, meaning that they are kept ready for future use. Cached portions that he references again count less against his usage limits than new content, so he can ask many questions about the papers while spending fewer messages than repeated uploads would take.

The saving holds while the cache lasts. After a long stretch of inactivity the cache expires, and his first message back counts that content in full.